Looking for an environment variable that turns on single sign-on for self-hosted Claude Managed Agents will turn up nothing. Many server settings, such as `secret_store.type`, have a `CMA_` variable, but the list of trusted OpenID Connect issuers does not. An operator declares those issuers in the YAML settings file under `auth.issuers`, one entry per issuer, and the server accepts tokens from the issuers named there. The setting starts out with no value.